**Filtering a Managed Agents stream down to paused calls in Rust**

Only some tool calls in a Claude Managed Agents (beta) session wait for a decision, so a Rust loop has to separate those from the rest. The verdict on each belongs to a person or to a rule you wrote. Allowing everything is never acceptable, and an unwatched run should deny. The separation is done with a match guard, `Event::AgentToolUse(call) if call.evaluated_permission == Some(Permission::Ask) =>`, where `Event` aliases `BetaManagedAgentsStreamSessionEvents` and `Permission` aliases `BetaManagedAgentsAgentEvaluatedPermission`. Calls that fail the guard reach the final `_ => {}` arm.